**Falling back from Haiku 4.5 for background tasks**

Haiku 4.5 is Claude Code's first pick for background tasks like session titles when the gateway offers it and `availableModels` and `deniedModels` permit it. Failing that, Claude Code takes the newest Haiku that is both offered and permitted, and it turns to the main model only if none qualifies. Versions v2.1.295 through v2.1.353 lacked the middle step and went from Haiku 4.5 to the main model. This order governs sessions signed in to a Claude apps gateway, Anthropic's self-hosted gateway, where `ANTHROPIC_DEFAULT_HAIKU_MODEL` hasn't pinned a model.